Dozens of throwaway test secrets have piled up from a hackathon where a board-game publisher tried out a playtest-feedback agent on Claude Managed Agents. The cleanup script calls the `/archive` path for each one, although the developer's intention was to delete them.

Archiving and deleting are two distinct operations in the Managed Agents API (beta), both for vaults (containers of secrets) and for credentials (individual secrets inside a vault). Archiving is a `POST` to the resource path plus `/archive`. Deleting uses the `DELETE` method on the plain resource path:

```
DELETE /v1/vaults/{vault_id}                               DeleteVault
DELETE /v1/vaults/{vault_id}/credentials/{credential_id}   DeleteCredential
```

The script should send DeleteCredential for a stray test secret in a vault that stays in use, and DeleteVault for a vault made only for the event. Python and TypeScript offer these as `client.beta.vaults.delete` and `client.beta.vaults.credentials.delete`.